**Reading a Sample Postmortem: INC-2190 in "Ship Your First Managed Agent"**

"Ship Your First Managed Agent" is a workshop in Anthropic's cwc-workshops GitHub repository, in which participants build an on-call agent team on Claude Managed Agents for a fictional e-commerce stack. It is a workshop sample and is not maintained. Its `memory-seed/incidents` folder contains sample write-ups of past incidents for that invented stack. One is INC-2190, a made-up incident dated 2026-03-03 about inventory p99 latency, meaning the 99th-percentile response time. The write-up has four parts.

*Root cause.* A Redis restart during maintenance emptied the cache that held SKU availability, the stock status of each product. Every lookup then fell through to the ledger aggregate on `db-inventory`, a query that takes 200 to 500ms uncached.

*How it was spotted.* Two signals moved in opposite directions. The `cache_hit` log lines dropped to zero, and `sku_stock` queries, which had been almost absent, rose to about 1/s and appeared on every request. That pairing is how a cold cache, one that has lost its stored entries, showed up in this incident's logs.

*Fix.* The cache refilled on its own in about six minutes.

*Lesson.* The write-up states: "SKU availability is only fast because of the cache. Anything that bypasses it turns a 40ms endpoint into a 500ms one. No errors, just slow, so it is easy to miss." The general point is that when an endpoint owes its speed to a cache, emptying or bypassing that cache sends lookups to the slower database query, and the only symptom is latency.